**How usage becomes a charge on Claude Models on Google Cloud (Anthropic managed)**

Claude Models on Google Cloud (Anthropic managed) is the Claude API, operated by Anthropic and reached through a customer's Google Cloud project. Context windows don't change with this route: each Claude model has the same context window size here as on the Claude API, so a prompt sized to a model's window on one fits that model's window on the other.

Payment, however, runs through Google Cloud. Anthropic meters usage and reports it to Google Cloud in Claude Consumption Units, each worth $0.01 USD. A report of 125,000 units corresponds to $1,250, and $40 of usage corresponds to 4,000 units. Google Cloud Marketplace handles the billing, the charges land on the Google Cloud bill, and no separate invoice comes from Anthropic.

One consequence matters to companies that hold a Google Cloud spend commitment. Their Claude usage on this offering counts toward the commitment just as their other Marketplace purchases do.

The monthly total has a built-in bound for organizations on the Start, Build, or Scale usage tier, each of which carries a monthly spend cap. When the organization reaches its cap, API usage pauses until the next month begins. An organization that can't wait requests higher limits, which is the route both for raising the cap and for restoring access sooner.

The cap shouldn't be read as the highest possible bill. Recent usage can take a few hours to count, so requests may go on succeeding for a while after the cap has been passed. That extra usage is charged to the customer as well.